**Annotated script: a first look at your keys with the Claude Admin API**

This Python script confirms which organization it is talking to and then prints the expiration of each active API key. It assumes that a Console Admin API key (`sk-ant-admin...`) is in `ANTHROPIC_API_KEY` for the opening call.

```python
import anthropic

client = anthropic.Anthropic()                                   # (1)

organization = client.organization.retrieve()                    # (2)
print(f"{organization.name} ({organization.id})")

api_keys = client.organization.api_keys.list(limit=10, status="active")  # (3)
for api_key in api_keys:                                         # (4)
    print(api_key.id, api_key.name, api_key.expires_at)          # (5)
```

1. The constructor receives no secret. The default client picks the Admin API key up from the environment, which keeps it out of the code.
2. `retrieve()` returns the organization that the credential belongs to, including its `id` and `name`.
3. `status="active"` narrows the list. The method also accepts `workspace_id`, left out here on purpose, since that filter excludes keys scoped to the organization.
4. The loop does not stop at ten. Iteration fetches further pages automatically, so `limit=10` only sets how many keys arrive per page. The list calls for users, invites and workspace members behave the same way.
5. `expires_at` holds the time at which the key expires. A key that has no expiration has `null` in this field, so those rows identify the keys that never expire.

Acting on the output is a separate step. The `update` method under `client.organization.api_keys` can rename a key, deactivate it, or do both in a single call:

```python
api_key = client.organization.api_keys.update(
    "apikey_01Rj2N8SVvo6BePZj99NhmiT", status="inactive", name="New Key Name"
)
print(api_key.name, api_key.status)
```